**Q: I assume the tenant allowlist in Claude for Government only matters at login, so people with open sessions carry on as before. Right?**

No. Claude for Government compares the user's tenant with the `Anthropic-Allowed-Tenant-Ids` header, the allowlist your network proxy adds, on each request. Someone already signed in to an unlisted tenant when the restriction takes effect gets an error inside the product: **Your organization restricts which accounts can be used from this network. Contact your IT administrator.** That error also appears when the user's application makes a request in the background. The wording differs from the sign-in refusal page, which is titled **This account isn't permitted from this network**, so your help desk should recognize both.